A trainee solicitor is told to check that every capitalized word in a share purchase agreement has a meaning given somewhere in the document. She asks whether the Definely plugin, which the Claude marketplace lists as structured contract review tools for legal teams, has anything for this chore. Three of its 20 tools concern defined and undefined terms:

```
get_list_of_defined_terms
get_list_of_undefined_terms
find_undefined_terms_in_this_text
```

A defined term is one that the contract gives a meaning to, and an undefined term is one that lacks a definition. Going by the names, the first two tools return lists of each kind, while the third looks for undefined terms within a given piece of text. They fit Definely's statement in its listing that its MCP server, which supplies these tools to AI assistants, can resolve definitions.